**Confirming that GitLab is connected to Claude Tag**

After saving the GitLab connector, an admin can confirm the result in two places. First, GitLab should now be listed on the **Claude's connectors** tab under Organization settings > Claude Tag. Second, Claude should report GitLab when asked about its access, provided the question is posed in a new thread and in a channel that has the connector on. The message to send is:

```
@Claude what can you access from this channel?
```